`modernize-review` is the code-modernization plugin's command for recording human decisions. For each rule that has been flagged, it records a person's verdict. Those verdicts are then read by the plan, the build and the tests. The plugin's changelog for version 1.0.0 lists the command under the heading "People decide what only they can." The plugin runs in Claude Code and is published in anthropics/claude-plugins-official.